**A PHP or Ruby script that administers a Claude organization**

From August 26, 2026, organization administration could be written in PHP or Ruby SDK code, and equally in Java, Go, C#, TypeScript, or Python, or run from the `ant` CLI. The script authenticated with either an `org:admin` OAuth token placed in `ANTHROPIC_AUTH_TOKEN` or an Admin API key placed in `ANTHROPIC_API_KEY`. The methods it called were the Admin API, exposed in the SDKs under `client.beta.organization`.